`claude_chat_snapshot_viewed` is the Claude Compliance API activity recorded when a user viewed a chat snapshot. It covers authenticated views as well as public, unauthenticated ones. In results from `GET /v1/compliance/activities`, the activity always includes the string `claude_chat_snapshot_id`, while `claude_chat_id` is optional and may be null, so the snapshot ID is the field to rely on when grouping views.